**Does the Claude Enterprise IP allowlist reach Claude Code, including the scheduled cloud tasks my developers set up?**

Partly. Claude Code is covered when users sign in with their Claude account. A developer outside the list receives a 403 API error with the message `Your IP address isn't in this organization's allowed range.` Claude Code cloud scheduled tasks behave differently: a blocked user's tasks go on starting runs, on schedule or on GitHub events, and no time limit ends them. The user also can't open or change those tasks in the Claude apps while outside the list. Removing the user from the organization, or taking away custom roles that grant the scheduled tasks permission, stops new runs. The allowlist is in beta.